Lazy AI is a web development platform that uses Claude, Anthropic's AI model, to lower the barrier to entry for building software. It automates complex tasks such as cloud deployment and code generation. Users, including people with limited technical skills, describe what they want in simple conversational prompts and use the platform to build functional web applications that way.